**A teammate says media from Claude's code execution sandbox is now "credentialed." Will our charts get a visible stamp, and must we touch our download code?**

No on both counts. On the Claude API, supported image, video, and audio files that Claude produces in the sandbox carry C2PA Content Credentials when you download them through the Files API. The credential is a signed manifest embedded in the file's metadata, so the visible content is unchanged. Your requests and response handling stay as they are, and an ordinary Python SDK download yields the signed file:

```python
file_metadata = client.files.retrieve_metadata(file_id)
file_content = client.files.download(file_id)
file_content.write_to_file(file_metadata.filename)
```

Signing covers supported formats only, such as PNG, MP4, and WAV. Text files, PDFs, and office documents aren't signed.